Opening an inbound port was the first idea at a solar panel installer, where a developer wanted Claude to reach site-survey tools on the company network. The network administrator asked for a design in which connections start from the inside.

An MCP tunnel on Claude Platform works that way. It links a workspace to private Model Context Protocol (MCP) servers through a tunnel stack of two components, both running inside the installer's network. The first is cloudflared, Cloudflare's open-source tunnel connector. It initiates outbound-only connections to the tunnel edge and carries encrypted traffic from Anthropic to the second component, the proxy. The proxy is Anthropic's routing component, which forwards each request to the right MCP server.

MCP tunnels are a research preview on the Claude API and are provided "as-is", with no uptime, support or continuity commitment.